# One issuer, two treatments

An OAuth issuer is the identifier that an authorization server publishes in its metadata and may place in its tokens. Claude Enterprise offers two ways to send OAuth calls for an MCP server through an MCP tunnel, and they treat the issuer differently. Both require a tunnel route to the authorization server.

With **Tunnel OAuth configuration**, a connector setting, the issuer keeps its value. You enter the existing `https://` identifier in the **Issuer** field, even an internal one such as `https://sso.example.corp:8443`, because Claude checks against it and never opens a connection to it.

With **split metadata**, you edit the metadata documents of both the authorization server and the MCP server, and `issuer` becomes the route's tunnel hostname. Several things follow:

- Each other application that validates `issuer` has to be checked.
- If tokens carry the issuer, the MCP server must accept the old value as well as the new one.
- Any `iss` value (RFC 9207) in the redirect after sign-in must be identical to the new `issuer`. Claude refuses the sign-in otherwise.
- The MCP server's `/.well-known/oauth-protected-resource` must name the new `issuer` exactly, with its path if it has one:

```json
{
  "resource": "https://docs.abc123.tunnel.anthropic.com/mcp",
  "authorization_servers": ["https://auth.abc123.tunnel.anthropic.com"]
}
```

The edited documents are served to every reader, and a tunnel hostname accepts connections only from Claude. Clients on your own network, Claude Code on a member's computer for instance, lose the ability to sign in. An organization with such clients should use Tunnel OAuth configuration.